`/v1/agents`, `/v1/sessions` and `/v1/environments` are the endpoints to which the data handling status of Claude Managed Agents dreams applies. That status has two parts. HIPAA is marked not eligible. Zero data retention (ZDR) is also marked not eligible, except for self-hosted Managed Agents under Legacy ZDR. Dreams are research preview jobs on the Claude API that reorganize an agent's memory store using transcripts from its past sessions.